**Authenticating the Claude Code Base Action with an OAuth token instead of an API key**

A GitHub Actions workflow that runs Claude Code against the Anthropic API directly does not have to use an API key; a Claude Code OAuth token can take its place. The Claude Code Base Action accepts that token through `claude_code_oauth_token`, whereas an Anthropic API key is supplied through `anthropic_api_key`. The step below authenticates with the token stored in a GitHub secret named `CLAUDE_CODE_OAUTH_TOKEN`:

```yaml
- name: Run Claude Code with OAuth token
  uses: anthropics/claude-code-base-action@beta
  with:
    prompt: "Update dependencies"
    claude_args: '--allowedTools "Bash(git:*),Read,Glob,Grep"'
    claude_code_oauth_token: ${{ secrets.CLAUDE_CODE_OAUTH_TOKEN }}
```